Sensor readings from each greenhouse get exported to a CSV in S3, and a crop-monitoring product starts one agent run per export from its Python service. The developer needs each run to say which export it belongs to.

In Claude Managed Agents (beta), the Python SDK attaches that reference when the session is created, through the `metadata` argument. Here `agent` and `environment` are the existing agent and self-hosted environment:

```python
session = client.beta.sessions.create(
    agent=agent.id,
    environment_id=environment.id,
    metadata={"input_file": "s3://my-bucket/data.csv"},
)
```

This call records the path and does not move the file, because Anthropic doesn't mount files into self-hosted sandboxes. The spawn script or `--on-work` handler later retrieves the session with `GET /v1/sessions/{session_id}`, reads `input_file` from `metadata`, and stages the CSV in the working directory before any tool runs.